A data analyst has Claude Code hand parts of a cleanup job to helper agents. For one tricky reconciliation step she wants the helper to work at a level of effort she chooses. She also generates agent definitions from a script, and some of the names it produces are very long.

Claude Code 2.1.292 added an `effort` parameter to the Agent tool, so Claude runs a sub-agent at the effort level the user asks for. She states the level she wants for that step, and Claude runs the sub-agent at it.

The same release changed agent names to allow at most 256 characters. A longer agent name is rejected. For a skill or a plugin file, a `name` longer than 256 characters is ignored instead. Her script needs to keep its names to 256 characters or fewer.